`inferenceVertexWorkforceUserProject` names the GCP project used for STS (Security Token Service) billing and quota when Claude Desktop on 3P signs in with Workforce Identity. The app labels it "Workforce Identity billing project". It is a string key, available since version 1.10628.0, and consent-required when a bootstrap server delivers it. Left unset, it defaults to the Vertex project ID configured in `inferenceVertexProjectId`.